**Code review: a JavaScript poll loop for MCP Events**

The loop below calls `events/poll` from the MCP Events extension. `send`, `save`, `handle` and `sleep` are the application's own helpers, and `send` returns the raw JSON-RPC response. The comments apply SEP-3415 as accepted (Final, created 2026-10-05); check the current specification for later changes.

```js
while (true) {
  const { result } = await send("events/poll", { name, arguments: args, cursor });
  if (result.cursor === null) throw new Error("missing cursor");
  cursor = result.cursor;
  save(cursor);
  result.events.forEach(handle);
  await sleep(result.nextPollMs);
}
```

**1. A null cursor is legal.** The cursor is the opaque position that the client sends back on the next poll. For an event type that does not support replay, the server MAY respond with `cursor: null`. Remove the throw: the client has nothing to persist in that case and keeps polling with `null`.

**2. `hasMore` is never read.** When it is `true`, more events are waiting beyond this batch, and the client SHOULD poll again immediately with the updated cursor while ignoring `nextPollMs`. Sleep only when `hasMore` is `false`.

**3. The delay has no floor.** Servers use `nextPollMs` to tune the frequency, backing off when rate-limited upstream or speeding up when they see activity. A misbehaving server could send a tiny value and cause a tight loop. Clients SHOULD enforce a configurable minimum, 1000 ms by default:

```js
if (!result.hasMore) await sleep(Math.max(result.nextPollMs, floorMs));
```

**4. Errors are not handled.** `NotFound`, `Forbidden`, `InvalidParams` and `Unsupported` arrive as a standard JSON-RPC error response, so the loop must check for one before reading `result`. No per-item error handling is needed: a request carries a single subscription, so there is no partial-success model.